**Testing both branches of a hook that calls a model**

A Claude Code mod hook may branch on a model's reply, like this `/grade` logic:

```javascript
const passed = reply.isAnswered && reply.text.startsWith('PASS')
return { text: passed ? 'Passed' : 'Try again' }
```

Each branch gets its own test, with the reply fixed in advance and no model running. One test supplies `text` starting with `PASS` and expects `Passed`; another supplies `text` starting with `FAIL` and expects `Try again`. The hook's `reply` is whatever sits under `value` in a stub for `$.model.complete`, registered as `model.complete`:

```typescript
on('model.complete', () => ({
  value: {
    isAnswered: true,
    text: 'PASS\nNice sentence.',
    usage: { input_tokens: 10, output_tokens: 5, cache_read_input_tokens: 0, cache_creation_input_tokens: 0 },
  },
}))
```